Delete project (`DELETE /v1/compliance/apps/projects/{project_id}`) in Anthropic's Compliance API is a hard delete. It removes the Claude project together with all of its associated data, which includes:

- all project documents and files
- all role assignments
- the knowledge base, if RAG is enabled
- sync sources

The deletion only goes ahead for a project with no attached chats; otherwise the response is a 409.